**Troubleshooting a freshly scaffolded commerce-agents service**

The checks below apply to a service built by `/scaffold-commerce-agent`, a command of the commerce-builder Claude Code plugin in `anthropics/commerce-agents`.

**Sessions or carts look different from one request to the next.** Count the workers. The reference `SessionStore`, the carts in the mock backends and `ChangeLedger` are held in a single process's memory, and a second worker splits sessions and carts across processes without any error. Stay at one worker until the real session store, cart service and change store are in place.

**The app's session store is being connected.** Subclass `SessionStore` (from the copied `examples/demo_common/sessions.py`) and confirm that all six storage methods are overridden: `read_state`, `write_state`, `read_messages`, `write_messages`, `delete`, `session_ids_for_user`. Check that `write_state` does a compare-and-set on the version, and leave expiry to the store. The service also copies `build_app`, `append_user_turn` and `stream_turn` from `host.py`.

**A seeding script or fan-out loses its changes.** Write-back is automatic only at the end of a request (by the request dependency) and at the end of a stream (by `stream_turn`). Routes skip `save` for that reason, but code holding a record outside a request has to call it.

**Times follow the server, not the user.** The example host calls `datetime.now()`, which gives the server's clock. Put the user's IANA `timezone`, or an aware `now`, on the session context.

**A tool answers "temporarily unavailable", or `ChangeNotApplicable` is raised.** Both can be expected. For a system not yet wired, the config switch stays on; a shopping method raises and the executor reports the tool as temporarily unavailable, and a merchant method raises `ChangeNotApplicable` naming the system. Merchant `stage_*` methods also raise it when a system is live but its flow is unindexed, while reads still reach the system.